Customers of an online wine shop keep receiving pairing suggestions for bottles that are out of stock, yet the Claude API assistant behind them scores very well in testing. The developer suspects that the tests can be passed without using the stock lookup at all.

An eval audit, a soundness check on the test suite itself, looks for three kinds of shortcut around the intended work:

- **Annotation artifacts** are surface patterns, such as question length, keywords or option order, that give the answer away.
- **Label leakage** means that the expected answer, or a near-paraphrase of it, appears somewhere the model can see.
- **Answerability from memory** means that the model recalls the answer from its training (parametric memory) in place of retrieval or tool use.

The developer draws a sample of cases and checks each one for all three. Questions about famous vintages turn out to need no lookup.